Three or four calls to `issue_read` per run made no difference to the scores in one Anthropic triage test on Claude Sonnet 5 (August 19, 2026). Runs that loaded a public GitHub MCP server's tools made those calls, cost $0.70 each, and scored 17, 16 and 16 out of 20. Runs that never called the server matched those scores at $0.56, 20% less. No tool search tool was present in the requests. The cheaper arm came from deferring the server's toolset, which was attached through the MCP connector.